`next_page` is the opaque pagination cursor in the response of `GET /v1/organizations/analytics/usage_report`, the legacy Claude API usage report for Claude Enterprise organizations (scope `read:analytics`). When `has_more` is true, pass it as the `page` parameter and keep the other parameters unchanged. It is null when `has_more` is false. A cursor can expire after the underlying data refreshes; the request then returns HTTP 410, and pagination must restart from the first page. Here `$NEXT_PAGE` holds the previous response's cursor:

```bash
curl -G https://api.anthropic.com/v1/organizations/analytics/usage_report \
    -H 'anthropic-version: 2026-10-21' \
    -H "Authorization: Bearer $ANTHROPIC_API_KEY" \
    -d 'starting_at=2026-09-01T00:00:00Z' \
    --data-urlencode "page=$NEXT_PAGE"
```